**Vega headline numbers?**

The Claude case study on Vega reports three results across production deployments of Vega's Claude-powered cyber defense platform. Customers reclaimed roughly 67% of analyst time, completed investigations up to 44 times faster, and paid up to 82% less for data than with ingestion into a legacy SIEM (security information and event management platform). The speed and cost figures are "up to" maximums, and the time figure is approximate. The study also cites a single customer, a Fortune 500 insurer, which cut its mean time to triage from 25 minutes to under 3.